**Handling a rejected `$.audio.play` call**

`$.audio.play` can reject, leaving a Claude Code mod's clip silent in a cloud session in the Desktop app's Code tab. Catch the error and pass its message to `$.ui.log`, then fix the cause that the message names. Inside the catch, the JavaScript line is:

```js
$.ui.log(error.message)
```

One message has a specific remedy. If the text includes `the app that shows this session can't play the clip`, convert the clip to a PCM WAV file no larger than 1 MiB.